**To take a workspace off a Claude API service account, do I send a DELETE with both IDs in the URL?**

Yes. The Remove Workspace From Service Account operation, a beta organization endpoint in the Claude API, uses the DELETE method and places the service account ID and the workspace ID in the path:

```
DELETE /v1/organizations/service_accounts/{service_account_id}/workspaces/{workspace_id}
```

Here `{service_account_id}` is the account you are changing and `{workspace_id}` is the workspace to remove from it. The request requires an OAuth access token with the `org:admin` scope, which can come from `ant auth login --scope org:admin` or a workload identity federation rule. An Admin API key is not accepted for this removal.